**Q: The custodian already labels each holding by security type. Surely Claude can use those labels to give me a rough drift number while I dig out the IPS?**

No. The `portfolio-rebalance-review` skill in Claude for Financial Advisors says a custodian's broad security type is not an asset-class sleeve (a bucket in the target allocation) and must never be mapped to one. Sleeves come from the IPS (investment policy statement), the model or the advisor. If the custodian is the only source and no IPS or sleeve mapping is on file, the data-sanity gate returns `BLOCKING` for missing sleeve tags, and the skill calls that "the gate working correctly." Claude asks for the target allocation and a sleeve mapping, or the IPS, and is told not to work out drift, even as a what-if, until the advisor supplies one.